**Reading a non-streaming Claude message that went through fallback**

Leading `fallback` blocks in a message mark handovers from one model to the next, one block each. The `usage` figures describe the final request. In the PHP SDK, a handover gets its block only when the retry carried a credit token, and `usage.iterations` is then filled too. A missing token doesn't prevent a non-streaming retry, and an exhausted list returns the final refusal as it was. This output comes from the client-side refusal fallback middleware, in beta in the Claude SDKs.